**Q: The Microsoft 365 connector in Claude Desktop fails with a plain network error. No AADSTS number at all. I assumed Anthropic's servers make these calls, so is this an outage on their side?**

The calls don't go through Anthropic. In Claude for Government, the Microsoft 365 connector runs on each member's machine, and Claude Desktop calls Microsoft Graph directly from that device. When sign-in or Claude's Microsoft 365 calls fail with a network error and no `AADSTS` code (the Microsoft Entra error identifier), the device can't reach the Microsoft Entra or Microsoft Graph host for your tenant's Azure cloud. Fix it on your network by allowing outbound HTTPS from members' devices to the Entra and Graph hosts for that cloud.